Using up all five `group_by[]` slots on a Claude cost query still leaves room to see which kind of cost or token each amount belongs to. On `/v1/organizations/analytics/cost`, in the beta Usage and Cost Analytics API, splitting by `cost_type` and `token_type` doesn't count toward the five. Expect a page to run longer than `limit` when you do this, since rows added by the split aren't counted. The `description` grouping known from the legacy cost report is gone here.